The agent behind a mobile game studio's localization pipeline edits string files and pushes branches successfully, but a teammate still opens every pull request by hand. In Managed Agents, a mounted repository gives the agent filesystem and git access only. Creating pull requests requires the GitHub MCP server, which offers the `create_pull_request` tool.

In Python, the declaration has two parts in `client.beta.agents.create`: a server entry in `mcp_servers`, and an `mcp_toolset` entry in `tools` that points to it.

```python
agent = client.beta.agents.create(
    name="GitHub Agent",
    model="claude-opus-5-6",
    mcp_servers=[{
        "type": "url",
        "name": "github",
        "url": "https://api.githubcopilot.com/mcp/",
    }],
    tools=[
        {"type": "mcp_toolset", "mcp_server_name": "github"},
    ],
)
```

The value of `mcp_server_name` matches the server's `name`, which is `"github"` in both places. No credential appears here. The GitHub MCP OAuth credential comes from a vault passed through `vault_ids` when the session is created.